**Decision guide: which check answers which question about a Claude plugin**

A developer preparing a plugin for the Claude plugin directory has several checks available, and each answers a different question. The developer portal mentioned below is at claude.ai/directory/manage, and Claude Code is Anthropic's command-line coding tool.

| Question | Check | When |
| - | - | - |
| Are the files well-formed? | `claude plugin validate ./your-plugin` in Claude Code (optional) | Before pushing |
| Does the plugin meet the directory's automated checks? | **Validate** in the developer portal | Before submitting |
| Does the plugin do anything it doesn't disclose? | The directory's security scan | After submitting, on each new commit picked up from the followed branch or tag |
| Is the output better with the plugin than without it? | `claude plugin eval` in Claude Code | Before submitting |
| Does the plugin load where users will use it? | Loading it on each of those surfaces | Before submitting |

The last two rows are the developer's own responsibility. Validation and the scan examine the plugin's construction and leave open whether it is useful to the people who install it.

For the output question, `claude plugin eval` compares results with and without the plugin and covers the plugin as a whole. The underlying method is to run the plugin's skills on real prompts and set the results beside what Claude produces without the plugin.

For the loading question, name every surface that the plugin's users will work on, and load the plugin on each one before submitting.